A member of a Claude Enterprise organization can keep a permission after one of their custom roles is removed, but only if a different role they hold through a group grants that same permission. Otherwise the access is gone, because removal strips the role's permissions from every group that had it assigned. Suppose two roles both grant web search and only one grants Claude Code: removing that one ends Claude Code access and leaves web search. Admins perform the removal by clicking the role's menu button and selecting "Delete role."